**Changing a self-hosted Agent Proxy secret without restarting**

To have a new secret value take effect while Claude Code's self-hosted Agent Proxy keeps running, store it in a file, which the proxy rereads for each request. Environment variables are loaded once, when the proxy starts. They also need care on a VM: secrets stay out of the `Environment=` lines of the systemd unit, and the alternative, a root-owned `EnvironmentFile=` with mode 600, suits only simple tokens, as systemd may alter backslashes or quotes there. In a secrets file entry's `material` field, the per-request option is `file:<path>` and the start-only option is `env:<NAME>`.